Tier Grouping, in the science teacher plan of Anthropic's `k12-lesson-differentiation` skill, gives one bullet per tier, each 15 words or fewer, stating the signal that places a student in that tier. One sentence on the evidence basis follows: either a prior CER (Claim / Evidence / Reasoning) exit ticket on the Performance Expectation, or "Default profile applied — no FA data available", where FA means formative assessment. A closing note reads "Tier assignments are revisable — revisit after the formative check."